**Q: When testing a command's arguments, I should cover bad and missing input too, not only confirm that `$1` gets filled in. Correct?**

Correct. Level 4, argument testing, in the testing guide of the command-development skill (plugin-dev plugin, Anthropic's claude-plugins-official repository) lists four checks for a Claude Code slash command. Positional arguments such as `$1` and `$2`, which stand for individual arguments by position, should work. `$ARGUMENTS` should capture all of the arguments. Missing arguments should be handled gracefully, and invalid arguments should be detected. Half of the list concerns substitution working properly, and the other half concerns input that is absent or wrong.